Before drafting a conservation report, a museum curator keeps asking herself a yes-or-no question: does the AI know about eighteenth-century textile dyes from one small region? She can't decide whether to trust it.

Claude Academy's AI Capabilities and Limitations course suggests a more practical question. Instead of "does the AI know this?", ask "how well-represented was this in what it read?" An AI model's knowledge comes entirely from training data, and coverage across topics is uneven.

Applied to her report, the question sorts the work. Basic chemistry is mainstream, well documented and stable, so it was probably well represented. One region's dye traditions are niche and local, so coverage is probably thin. She can lean on the model for the first part and supply her own reference documents for the second.